# The `resolveSettings()` snapshot and how it differs from a live session

Claude Code builds its effective settings by merging several sources. The TypeScript Agent SDK exposes that merge through one function:

```typescript
function resolveSettings(
  options?: ResolveSettingsOptions
): Promise<ResolvedSettings>;
```

`resolveSettings()` works out the effective Claude Code settings for a directory. It uses the same merge engine as the CLI but never spawns the Claude CLI, so a program can look at the configuration a `query()` call would see before it makes that call. The function is alpha, and its API may change before it stabilizes.

The result is a snapshot, and it departs from what a live `query()` session applies in three respects.

The first concerns administrator policy. `resolveSettings()` does read MDM (device management) sources, among them the macOS plist and the Windows HKLM and HKCU registry hives. It doesn't execute `policyHelper`, the subprocess that an administrator can configure.

The second concerns server-managed settings. The function doesn't fetch them. A caller that wants them in the merge supplies the payload from `/api/claude_code/settings` as `options.serverManagedSettings`, which is `undefined` by default. Keys in that payload that are non-restrictive pass through unfiltered.

The third concerns `permissions.defaultMode`. The snapshot reports this value as-is from every tier. It can therefore show `'auto'` or `'bypassPermissions'` taken from project or local settings, although a live session ignores those two values when they come from those tiers. Seeing either value in the snapshot doesn't establish that a session would start in that mode.